**I like keeping one big running chat for everything in Claude for Government and coming back to it through the day. Is that why my allowance drains so fast?**

Very likely. Claude rereads the conversation each time you send a message, so a long conversation consumes your allowance faster. Returning after a break adds to it, since your first message back in a long conversation can use much more.

Try to finish long work in one sitting. When you no longer need the earlier messages, begin a new conversation. Do the same for unrelated tasks: if you reviewed a contract in the morning and want a meeting agenda in the afternoon, open a fresh conversation for the agenda.